"It worked in staging" is the complaint at a furniture retailer, where the production config for a returns agent names a different model from the staging one. In production, every attempt to open a session comes back with status 400, the error code `async_tools_unsupported` and a message that includes `does not support async tools`.

The app uses Claude Managed Agents (beta, header `managed-agents-2026-04-01`) and creates sessions with the `async_tools` field. That message means that a model doesn't support async tools, and the message names which model it is.

Two fixes exist. The team can choose a model that supports async tools, or it can leave `async_tools` out of the creation request (`asyncTools` in Java and PHP, `AsyncTools` in C# and Go). The code `async_tools_unsupported` also comes with a different message, `is not available for this session`, so the message text is what identifies the model as the cause.